For troubleshooting, a camera-rental shop's developer wants each log line to identify the exact login token involved, and has been joining the user identifier to a timestamp. The logger reads those values before any signature check.

The ID token from signing in with Claude, a Beta Service, already has a unique ID in its `jti` claim. It is a signed JWT, and the app must validate it before using any claim, so the order of steps needs to change. The token includes these claims:

| Claim | Value |
| --- | --- |
| `iss` | `https://identity.anthropic.com/users` |
| `aud` | The app's client ID |
| `iat` | Issue time |
| `exp` | Expiry time |
| `nbf` | Time before which the token isn't valid |
| `jti` | Unique ID for the token |

An ID token from a refresh has fewer claims than one from a sign-in: it lacks `nonce`, `auth_time`, `email_verified`, and `amr`.